**With matter workspaces turned on in the ip-legal plugin, what changes for the cease-desist skill? Can it look at my other matters' files?**

When matter workspaces are enabled, the cease-desist skill in Anthropic's claude-for-legal repository loads the active matter's `matter.md` for matter-specific overrides, for example a different enforcement posture or a different approver. Outputs are written to that matter's own folder:

```
~/.claude/plugins/config/claude-for-legal/ip-legal/matters/<matter-slug>/
```

On other matters, the skill tells Claude never to read another matter's files unless the `Cross-matter context` setting is `on`. Without that setting on, Claude is directed to leave other matters' files unread.